**Worked example: reporting the real cost of a campaign**

The ad-manager skill in Anthropic's Small Business plugin gives this model report for reconciling an ad platform's figures with those of a CRM (customer relationship management system):

```
Paid social — Spring Tune-Up
  Spend                      USD 1,840
  Platform says              34 conversions, USD 54 each
  CRM says                   19 leads tagged to it, 6 became jobs
  Cost per real job          USD 307
  The gap                    The platform counts people who saw the ad and called
                             later. The CRM only counts what got tagged.
                             Real number is probably between the two,
                             closer to the CRM.
```

The lines follow the skill's method. "Platform says" holds the platform-reported results for the campaign: USD 1,840 divided by 34 conversions rounds to USD 54. "CRM says" holds the leads and closed deals carrying that source over the same dates. Both are displayed together with a label showing who reported each.

The figure the owner steers by is cost per closed job from the CRM: USD 1,840 divided by 6 jobs rounds to USD 307. The platform figure is to be labeled the optimistic bound.

HubSpot can supply the CRM side. The skill marks it optional but high value, since leads and closed deals by source check the truth of platform claims. For revenue actually collected in the period, QuickBooks, Shopify and Square are optional sources.

The report keeps USD 54 and USD 307 apart. The skill tells Claude never to publish one blended figure, because owners forward these numbers to partners and lenders.